**A note to a new teammate joining our Claude API project**

Hi Ifeoma,

In your first week you'll hear "remote MCP" a lot, so here is what we mean by it. A remote MCP server is a server that gives remote access to services and tools over the MCP protocol. When our application needs Claude to reach something that another company hosts, we connect to that company's remote MCP server with the Anthropic MCP connector API. Each connection widens what we can build as developers and what our end users can get done with Claude.

We connect only to servers we trust, and only after reading the provider's security practices and terms. Please raise any candidate with the team before you wire it in.

When a server is cleared and the work lands on your desk, do two things before you open the provider's connection instructions. Read the documentation for that particular server, and confirm that you hold the authentication credentials it needs.

You asked at lunch whether Claude treats these tools specially. It doesn't. After the connection is made, a remote MCP tool has the same triggering behavior as any other tool, so what you already know about when Claude reaches for a tool carries over.

If you want to browse for ideas, Anthropic's documentation shows some example servers, and that list is only a sample. Hundreds more MCP servers are on GitHub at https://github.com/modelcontextprotocol/servers. Finding a server there doesn't change our rule about trust.

See you at standup,
Daniel